A zoo's Go service that writes exhibit signs builds its Claude client without trouble, yet no request succeeds. The constructor looks like this:

```go
client := anthropic.NewClient(
	option.WithAPIKey(apiKey),
	option.WithProfile("work"),
)
```

Go SDK v2 allows one credential option from `option.WithAPIKey`, `option.WithAuthToken`, `option.WithConfig`, `option.WithProfile` and `option.WithFederationTokenProvider`. Two are an error. `anthropic.NewClient` has no error to return, so each request the client makes fails with it instead. Keep the option you want:

```go
client := anthropic.NewClient(option.WithAPIKey(apiKey))
```

The conflict can also be indirect. `NewClient` already applies `anthropic.DefaultClientOptions()`, so don't pass that function's result too. If you do, the credential it finds in the environment counts as one you passed.